An application that handles Claude's tool calls itself, sends back the tool results and keeps the conversation history is running the manual tool-use loop. For Rust developers, that loop is the route to take. The beta tool runner that automates this work is available in the Python, TypeScript, C#, Go, Java, PHP and Ruby SDKs, but the Rust SDK doesn't include one.